**Does swapping models count as editing the conversation?**

*Our router sends easy turns to a cheaper model and hard ones to a stronger one, all in one Claude API conversation. I assumed that changing `model` fails the check on replayed thinking, like rewriting a message would. Right?*

Not quite, because two separate checks are involved. The prefix check asks whether the conversation before a replayed `thinking` block is unchanged. The `model` field isn't part of that record, so a switch by itself never fails it. A switch triggers the model check, which asks whether the current model reads blocks from the model that produced them, and is reported as `model_binding_mismatch`. A block the current model cannot read is dropped, not rejected. This was observed with `claude-opus-5`, `claude-opus-5-5`, `claude-fable-5` and `claude-fable-5-1`.